**Why a preserved-thinking measurement starts with a broken conversation**

On Claude models with preserved thinking, such as Claude Fable 5.2, each `thinking` block carries a `signature` that records the system prompt, tools and messages that came before it. When the transcript is sent back, the Claude API checks that this prefix still matches. An edit to an earlier turn is a prefix break. The Python script `drop_block_probe.py` replays conversations to count such breaks.

A count of zero is ambiguous. The harness may be clean, or the check may never have run. The probe's `--self-test` mode separates these cases by running one conversation that is broken on purpose and confirming that the API reports it. Break counts deserve trust only once that test has passed.

The self-test consists of three short requests. The first mints a thinking block from a one-turn conversation. The second replays that conversation honestly as turn two. The third replays it again with the first user message altered. Each is billed at the model's normal rates.

The two replays have opposite expected results. With the `thinking-binding-controls-2026-08-01` beta, which the probe sends, the honest replay should come back with `input_transformations: []`, meaning that nothing was dropped. The edited replay, in the default mode, should come back with a single entry of the form `{"type": "thinking_dropped", ...}` whose `reason` is `"prefix_binding_mismatch"`. On the Claude API there is one more signal: the diagnosis header names `pattern=first_message_rewritten`, which matches the edit that the probe made.